**Once my MCP server is live in Claude's Connectors Directory, do I get any data on how it's doing, or am I flying blind?**

You do get data. After your connector is published in the Connectors Directory, you receive server health metrics and usage metrics for it as its author.

These metrics come after publication, and approval is not the same as publication. Anthropic's automatic policy compliance scan approves a submission as a Community connector by default, but the connector is listed only when **Publish** is selected on its page in the developer portal at claude.ai/directory/manage. If you haven't done that yet, publish first. Should the button not appear for you, an organization Owner or anyone with the **Directory** permission can publish the connector.